**There's a Delete encryption key button in the Claude Console and a delete option in our KMS. Do they do the same thing? Which conditions apply to the Console one?**

They're separate actions on separate things. Under customer-managed encryption keys (CMEK), the key lives in your key management service (KMS), and Claude stores just a record that points to it. **Delete encryption key** in the Claude Console removes that record. Deleting in the KMS removes the actual key, after which Anthropic can't recover the data it protects.

The Console action is allowed only while no workspace uses the key, and an archived workspace still counts as using it. Once the record is deleted, you can't undo the deletion.